# "You don't have permission to change this setting" in Claude Tag

"You don't have permission to change this setting. Your previous setting is unchanged." is a Claude Tag error shown when you change a setting at `claude.ai/admin-settings/claude-tag` or on the **Admin** tab of a channel's Configure page. It means your role lets you open the Claude Tag settings but lacks permission to change that particular one. Ask an Owner of your Claude organization to make the change for you.